**Someone gave me a formula with an exponential in it for Claude cache hit rate. What is it, and what units go in?**

That's the Poisson-arrival approximation: hit rate ~ `1 - e^(-lambda·TTL)`. Lambda is the request rate in requests per second, and TTL is the prompt-cache entry's time to live, which has to be in seconds to match. For a feel of the curve, `lambda·TTL` = 1 gives about 63%, and 3 gives about 95%.

```python
import math

def approx_hit_rate(requests_per_second, ttl_seconds):
    return 1 - math.exp(-requests_per_second * ttl_seconds)
```

Treat it as the fallback for when aggregate request volume is all you know about a Claude API workload. If request timestamps exist, simulate hits from them instead, and if `response.usage` logs exist, measure the rate.